When only particular people's chats matter, as in a legal hold on named custodians (specific users), a Claude Enterprise organization can restrict the Compliance API chat list to between one and ten of them. Doing so fixes the order to `created_at`; requesting `order_by=updated_at` fails with 400. In exchange, paging works in both directions through `after_id` and `before_id`, and `project_ids[]` becomes usable. The List chats parameter responsible is `user_ids[]`:

```bash
--data-urlencode "user_ids[]=user_01WxYzAbCdEfGhJkMnPqRsTu" \
--data-urlencode "created_at.gte=2025-06-01T00:00:00Z"
```